`UnhandledMatchError` is what PHP throws when `MessageParam::with()` receives its arguments in the old order under the Claude API PHP SDK for API version `2026-10-21`:

```php
MessageParam::with('Hello, Claude', 'user'); // old order: throws
```

The method expects `role` first now. PHPStan issues no warning for this mistake. The error class differs in two cases: if `content` is a list, or if `role` is an enum case, PHP throws a `TypeError`.